**Q: Halfway through a long Claude session I need to add a rule and take away a tool. I've been editing the system prompt and the tools array. Is there a way that's friendlier to my prompt cache?**

Claude Platform has a feature for each edit. To add the rule, use a mid-conversation system message: a system instruction inserted partway through the conversation. It leaves the top-level system prompt unchanged, along with the cached prefix before it.

To remove the tool, use mid-conversation tool changes. They let you offer or withdraw tools partway through without changing the tools array, so the cached prefix stays valid. With both, the system prompt and tools array you started with remain untouched.